**The `specification/stable` directory of ext-auth**

`specification/stable` is the directory in the `modelcontextprotocol/ext-auth` GitHub repository where both Model Context Protocol (MCP) authorization extensions are specified. It covers OAuth Client Credentials, for machine-to-machine authentication, and Enterprise-Managed Authorization, for access through an organization's identity provider. The directory is at https://github.com/modelcontextprotocol/ext-auth/tree/main/specification/stable.